Skills API uploads are how a custom skill bundle reaches a workspace for Claude Managed Agents (beta). The bundle, a directory containing `SKILL.md` and any supporting files, goes straight to that API and does not pass through the Files API. Amazon Bedrock is the exception, because agents on that platform get skills from folders without the Skills API.